**Am I stuck with my test batches for a month?**

*So I went a bit wild trying out Claude's Message Batches API yesterday and now have a pile of throwaway batches, all finished. I read something about 29 days and assumed they're locked until then. True?*

No, they aren't locked. The 29 days, counted from batch creation, is the upper limit on how long batch processing stores request and response data. It is not a waiting period for deletion. Any message batch that has finished processing can be deleted whenever you like, including today:

```
DELETE /v1/messages/batches/{batch_id}
```

Call it with each throwaway batch's ID. The exception is a batch that turns out to be still in progress, which must be canceled before it can be deleted.